Three researchers share an office, and each installed Claude Code with npm. When an update is under way and they open a background session, Lena's fails instantly with `EACCES`, Arjun's fails after about ten seconds, and Beatriz's waits longer and then opens.

Their versions can explain the difference. `EACCES` here usually means npm was replacing the Claude Code binary, so Claude Code couldn't run it to start the background service that hosts background sessions. Before v2.1.246, Claude Code failed at once, without waiting. Before v2.1.257, the wait stopped at ten seconds in every case, so the error appeared while another Claude Code process was still downloading an update. From v2.1.257, Claude Code waits up to ten seconds, and up to two minutes while an npm install of Claude Code is visibly still running.

Lena and Arjun can retry after the update finishes.